A freelance app developer pays for the Max subscription and works with Claude Opus 4.7. A friend once sent her a launch command for Claude Code with an extra switch that unlocked an additional mode. She has two questions: does her plan include that mode, and does she still need the switch?

The mode is auto mode, and Claude Code 2.1.111 answered both questions. That release made auto mode available to Max subscribers, on the condition that they are using Opus 4.7. Her plan and her model together meet it.

The switch was `--enable-auto-mode`. As of 2.1.111, auto mode no longer requires that flag, so she can leave it out of the command she uses to start Claude Code.